**Why the example client sends an ID and Claude fetches the text**

In the example client from the Claude Academy course "Claude with Amazon Bedrock", a reformatted document comes back from Claude after a tool step. The user message that starts the exchange carries two things: instructions for rewriting and the ID of the selected document. The document's content is obtained next, when Claude calls on the tools available to it, and the rewritten version follows as the response. That opening user message is the Model Context Protocol (MCP) server's "format" prompt with the ID interpolated.